A catering company's order screen shows a Submit button for the menu, another for the invoice and a third for the delivery note. The agent that files orders, built on Claude's computer use tool, was told to "submit it" and cleanly pressed the wrong one. The developer's first instinct is to recheck the coordinate math.

Scaling is not the likely culprit when Claude chooses an entirely different element. The usual causes are an ambiguous instruction or visually similar elements sitting near each other, and this screen has both. The fix lies in the prompt. Describe the element by appearance and position, as in "the blue Submit button in the bottom-right". It also helps to break the interaction into smaller steps: open the invoice panel first, fill in the amount next, and only then name the button to press.